**Q: I just want to tweak one skill in a Claude for Legal plugin. Is there anything I need to look at before I open the skill file?**

Read that plugin's `CLAUDE.md` first. The workflow notes in the contributing guide for anthropics/claude-for-legal ask for this before editing any skill in the plugin. `CLAUDE.md` is the plugin-level instruction file, as opposed to the SKILL.md that describes a single skill.

The guide names four things in it that shape what a skill should say and what it should omit: the practice profile, the integrations table, the shared guardrails and the decision-posture statement. The request covers any skill in the plugin, so it applies to your edit as well.